Ben has a background Claude Code session that wakes up repeatedly to check a slow deployment. He attaches to it for a look, sees it idle between checks, and wants to leave without cancelling the next check. Later he will want to end the checks for good.

The repeating checks are a `/loop`, and two different keys cover his two wishes. Claude Code 2.1.295 (October 8, 2026) changed Ctrl+C at the idle prompt of an attached background session to leave a pending `/loop` wakeup alone. Pressing Ctrl+C twice detaches Ben from the session, and the loop keeps running.

To stop the loop, he presses Esc. Anyone used to ending a loop with Ctrl+C in that situation should know that, from 2.1.295, the loop continues after they detach.